Your settings file for self-hosted Claude Managed Agents might already contain a `risk_detection` section when you decide to turn off risk detection, the review of agent sessions for risky acts. Add the new key to that existing section. The name `risk_detection.serve` tells you the layout, because every dot marks one nesting level:

```yaml
risk_detection:
  serve: false
```

Kubernetes deployments place this under `config` in their existing `server` block. Finish by applying the change.